The operations director at a mid-sized retailer is about to let several teams tag `@Claude` in Slack. Before approving, he wants to cap what the company can spend, decide who gets access, and tell accounting where the charges will land. He has been looking through Slack's menus for those controls.

For Claude Tag, Anthropic's hosted Slack app, they are in claude.ai. Access controls and spend limits are both set in claude.ai admin settings, so an admin goes there to decide who can use Claude and to set the limit. Usage is billed to the organization's usage balance, which answers accounting's question. Governance and billing are among the parts that Claude Tag takes care of. With a Slack bot built on the Claude API, which calls the API with the team's key, the team would otherwise build those parts itself.